**Q: Checking my understanding of the Tres Finance `triggerCommit` mutation: passing `null` for `internalAccountIds` collects data for every wallet in the org, correct?**

Correct. In `triggerCommit`, the GraphQL mutation that starts on-chain data collection (a commit) in Tres Finance, `internalAccountIds` is `null` for all wallets. To limit the run to specific wallets, you pass an array of wallet IDs instead. The other variable, `balancesOnly`, sets the mode: `true` collects balances only, and `false` runs full data collection, which covers transaction history as well as current balances. The tres-data-collection-commit skill in the TRES Finance plugin for Claude Code fills both variables from the user's answers about mode and wallets. A full collection across the whole org therefore uses `balancesOnly` set to `false` and `internalAccountIds` set to `null`.